# Troubleshooting Claude Desktop managed configuration after the August 2026 releases

**The configuration fails to load on v1.32352.0 or later.** Look for a URL with a username and password in it, in the form `https://user:password@host…`. Version 1.32352.0 (2026-08-17) introduced a breaking change: URL settings in managed configuration began rejecting values with embedded credentials, and a configuration that depends on them does not load until they are removed. Strip them out and send authentication through `bootstrapHeaders` (an object of bootstrap request headers) or `bootstrapHeadersHelper` (a string for a bootstrap headers helper script). Both arrived in v1.32885.1 (2026-08-18):

```json
{
  "bootstrap": {
    "headers": "<object>",
    "headersHelper": "<string>"
  }
}
```

**A hosted plugin marketplace is refused.** For an `allowedPluginMarketplaces` entry whose `source` is `url`, compare `manifestSha256` with the file being served. This string subfield, added as beta in v1.32352.0, is the SHA-256 of the exact `marketplace.json` the marketplace may serve, and any other digest is refused. Confirm too that the field is present when `installationPreference` is `auto_install` or `required`, because those values make it mandatory.

**A `builtinToolPolicy` key is dropped with a configuration error.** From v1.37937.0 (2026-08-25), keys could be bare tool names or argument-scoped Claude Code permission rules, such as `Bash(curl *)` or `Edit(**/*.env)`. In that release `WebSearch` and `WebFetch` accepted only the bare name, and a key that is not a usable rule is discarded with this error.

**A tool with an `ask` rule runs without prompting.** Check the app version on that machine. Builds older than v1.37937.0 drop an argument-scoped `ask` entry as an unknown tool, so no prompt appears. Hold such entries back until every device has the release.